Self-hosted and under Legacy ZDR: those two conditions together describe the only exception to a "Not eligible" status for zero data retention (ZDR) on one Claude Platform beta feature. Self-hosting without Legacy ZDR is outside the exception, and so is Legacy ZDR without self-hosting. The feature with this status is Claude Managed Agents, where developers define reusable, versioned agents and start sessions that run tasks with them.